**The `diligence-grid` Template: Two Modes of Data-Room Review**

A virtual data room (VDR) is the online store of documents examined in a deal. The `diligence-grid` cookbook in Anthropic's GitHub repository anthropics/claude-for-legal is a Claude Managed Agent template for reviewing those documents in batches. It shares its source with the `corporate-legal` plugin, and its directory is the Managed Agent cookbook for `POST /v1/agents`.

The template runs in one of two modes, and the mode is selected per steering event.

*Watch mode* monitors the VDR for uploads that have arrived since a cutoff. It classifies each new upload against the deploying team's diligence request-list categories and flags those that fall into the high-priority categories: Material Contracts, Litigation and IP. The classifier works from metadata and previews and does not read full documents, so an upload tagged "low priority" can still be the side letter that changes the deal. The README therefore says to treat the watch report as a queue, not a filter.

*Grid mode* is the `tabular-review` skill running headless across a fleet of extractor workers. It reviews a folder of documents against a column schema. Each document becomes one row, each data point becomes one column, and every cell is cited back to a verbatim quote from the document. The README calls this mode "The M&A diligence workhorse."

The README limits what the output means: "Every cell is a lead, not a finding." A grid is not a representation, a disclosure schedule or a diligence memo until a lawyer has read the underlying documents. The quote in each cell exists so that verification is fast. The reviewer reads the document, checks the quote and marks the `Verified` column, and a lawyer decides what goes into a rep, a schedule or a memo.